When an agent in the anthropics/healthcare contracts workflow fails with "agent terminated early: input_schema is invalid", while the documents server reports no error and `tools/list` looks normal, a tool schema is at fault. The contracts `verify` skill attributes this pattern to timing: schema validation is done by the API when an agent is spawned, which is why neither the server nor a plain tool listing shows it. The standard that the skill says every tool schema must meet is JSON Schema draft 2020-12.